**Our Bedrock traffic goes through a gateway proxy rather than straight to AWS. How do I make Claude Desktop use it, and what format does the value need?**

Set `inferenceBedrockBaseUrl`, labeled **Bedrock base URL** in the app. In Claude Desktop on 3P (third-party inference), this string key has existed since version 1.2581.0 and is meant for VPC endpoints or gateway proxies. Write the value as `https://` followed by the host, plus whatever path that host needs. If the host is one of Amazon's Bedrock Mantle hosts, the path must include `/anthropic`, as in `https://bedrock-mantle.us-east-1.api.aws/anthropic`.